**Q: As I understand it, picking the model for Claude Tag in Terraform means pinning one exact model ID. Is that the only option?**

It is one of two options. In the Anthropic Terraform provider, `settings.model` on the `anthropic_beta_claude_tag_slack_workspace` resource is a string that sets the model Claude uses, and it accepts either the identifier of a model or the name of a model line. Whichever form you choose, the organization must be entitled to that model or model line for Claude Tag.

The attribute is optional, and null clears it. A cleared `model` is inherited rather than stored on the workspace, and Terraform clears it as well if you leave it out of `settings`.